**How do I see which members one of our organization's Plugins is set up for?**

Call the List Plugin Installation Settings endpoint of the Plugins API, which is available to Claude Enterprise organizations only (and not to those with HIPAA readiness enabled):

```
GET /v1/organizations/plugins/{plugin_id}/installation_settings
```

It returns the installation settings of an organization-owned Plugin. Installation settings are the records that say which members the Plugin is for. Put the Plugin's ID in the `plugin_id` path parameter; these IDs carry the prefix `plugin_`, as in `plugin_01JyHfbRkZvD1gW7oTqXc3Ne`. The settings are ordered by creation time, with the most recently created setting first in the list.